**Specific prompts in Claude Code**

A specific prompt in Claude Code names the file, describes the symptom and states what "fixed" looks like. Supplying these up front usually saves a round of corrections later. The request "fix the login bug" has none of them, while this version has all three:

```text
users report login fails after the session times out. look at token refresh in src/auth/, write a failing test that reproduces it, then fix it
```

Such a prompt also states any preference between two reasonable approaches, since Claude cannot read that preference from the code.